**Giving Claude tools without hand-written JSON schemas**

Claude needs a properly formatted schema for every tool on a Model Context Protocol (MCP) server, and writing those JSON schemas manually is complex work. A Python developer can skip it. Write the tool as a normal function, add type hints to its parameters, describe each parameter in a short sentence, and put a decorator on top. The schema is then produced automatically from that code. This is how the official MCP Python SDK works; in version 1 the decorator is `@mcp.tool` and the parameter descriptions come from Pydantic's `Field` class.